A bucket that once served a workspace and now serves none must be kept, along with Anthropic's access to it. For Enterprise Frontier Safeguards (EFS) customer-owned storage, in beta, the Claude Console's **Storage destinations** calls this Draining, and the Admin API reports `draining`. A bucket that is only registered is Needs setup (`pending_configuration`). After activation, while no workspace uses it, it is Ready (`available`). Once at least one workspace is set to use it, it is Active (`active`). The API values come from `status.type` on the bucket's External Storage record.